**Inherited a service pinned to `claude-opus-5-5`**

*I just took over this codebase and have no history on it. Is this model old, and do I need to drop everything and replace it this week?*

There's no emergency. That ID is Claude Opus 5.5, which came out on September 22, 2026. Its lifecycle status reads "Active (legacy)": it is still available, but it is no longer the current Opus model. Retirement will come not sooner than September 22, 2027. Read that date as the earliest possible one, not as a scheduled shutdown.

Put a migration on your roadmap all the same. Developers on Claude Opus 5.5 should consider moving to Claude Opus 5.6, the current Opus model, and Anthropic provides a migration guide covering what changes between the two.